A customer support lead asks Claude in Slack to carry out a step for her team, and it does not go through. She needs to know whom to approach: an admin, or simply Claude again with a confirmation.

The Claude Code 2.1.268 changelog records an improvement to Claude Tag, Claude in Slack, on this point. When an action is blocked, Claude says which of three things stopped it: a permission check, its own decision to confirm first, or missing access. Reading the reply tells her which case she is in.

The same changelog entry improved reply speed. Claude runs several read-only lookups at once instead of one after another, such as searching Slack, reading a thread and finding people. A question that needs all three lookups benefits from that change.